**What is MCP's SEP-1613, and can I treat it as the rulebook for my server?**

SEP-1613 is a Model Context Protocol (MCP) proposal titled "Establish JSON Schema 2020-12 as Default Dialect for MCP." Ola Hungerford authored it, it was created on 2025-10-06, its type is Standards Track, and its status is Final. It made JSON Schema 2020-12 the default dialect, meaning the default JSON Schema version, for schemas embedded in MCP messages.

You shouldn't treat it as the rulebook, though. Because it reached Final status, it is preserved as a historical record of the design as accepted, and protocol changes made after finalization are not reflected in it. For authoritative requirements today, use the current MCP specification and its changelog.